**Preventing Claude from overwriting a changed file**

A file can change between the time it was last read and the time Claude writes to it, and an unguarded write would overwrite the changed file. The agent harness, the scaffolding of loop, tools and guardrails around Claude, can guard against this inside its write tools, such as edit. Anthropic's April 2, 2026 article on harness design calls this feature a staleness check.